Four polling errors can come back during Zoom's device flow for devices without browsers, and the zoom-oauth skill in the partner-built Zoom plugin (anthropics/knowledge-work-plugins) gives an action for each. `authorization_pending` means the user has not authorized yet, so the app keeps polling at the interval. `slow_down` means polling is too fast, so the interval grows by 5 seconds. `expired_token` means the device code expired after 15 minutes, so the flow restarts with a new device code request. `access_denied` means the user refused, and the app handles the denial without retrying.